Output tokens that return quoted text from a source document are not charged to the user, while processing those documents may consume additional input tokens. Anthropic set out these two points on June 23, 2025, noting that its standard token-based pricing model applies. They describe the cost of Citations, the API feature through which Claude references the sentences and passages behind its responses.